A software house runs a recipe app and a coding assistant in separate workspaces on Claude Platform on AWS, each in a different region. The recipe app's lead asks to review only her own product's messages flagged by automated safety monitoring, and an administrator plans to restrict the grant to her workspace.

IAM cannot narrow it that way. The Safety Cases API actions are account-scoped, take `Resource: "*"`, and cannot be confined to one workspace's or one region's cases. This holds for `RevealAccountComplianceReviewCases`, `RevealAccountComplianceReviewNotices`, `RevealAccountComplianceReviewItem` and `RespondToAccountComplianceReviewCase`.

Granting them to the lead would reach the coding assistant's cases as well. The administrator should give these actions only to principals trusted with every Safety Case and flagged message in the organization.